**Two kinds of thinking in one settings screen**

A math tutoring app lets administrators pick a Claude model and type in how many tokens it may spend working through a problem. As newer models join the dropdown, the developer realizes that this number box doesn't describe how all of them work.

Claude Platform has two modes with separate names. Extended thinking is the manual mode on earlier models, where the developer sets `budget_tokens`. Adaptive thinking lets the model decide how much to think, steered by the effort parameter. Claude Opus 5.6, Claude Sonnet 5.6, Claude Fable 5.2 and Claude Mythos 5 (verification required) have adaptive thinking always on, and Claude Haiku 5.5 has adaptive thinking too. The settings screen should show an effort control for these models and keep the token box for earlier models that use extended thinking.